**Which RIA Sign tools cover drafting, uploading and sending?**

Eight of the tools in the RIA Sign plugin, the WhatsApp e-signature plugin in the Claude marketplace, fall into that group:

- `analyze_contract`
- `generate_contract`
- `request_upload_url`
- `upload_file`
- `send_document`
- `send_contract_text`
- `send_structured_contract`
- `send_template`

They line up with what the plugin can do at this stage: send a PDF to one or more signers, draft a contract from a plain-language description, or send contract text you already have. Be careful with sending, because RIA Sign dispatches real WhatsApp messages to the signers when a document is sent.